A newly hired quality technician is writing up porous castings. She has no access yet to the plant's past quality records, and nobody has sent her the official form. She asks Claude whether this defect is new.

The `ncr-writeup` skill in the Claude for Manufacturing plugin normally searches prior nonconformance reports (NCRs) and CAPAs, the corrective and preventive action records, at the moment of writing. When the quality document library is unavailable, it records `no_searchable_history` and never presents the problem as a first occurrence.

For the missing form, the skill falls back to a neutral NCR structure covering its four questions: what was found, against which requirement, how many parts, and where they physically are. It flags that the plant's or customer's controlled template was not available.